**Q: How do I actually build the thing that verifies my ported code behaves like the original?**

Anthropic's July 16, 2026 guide to code migrations with Claude Code calls this the judge and builds it in three steps. First, categorize the existing tests, using Claude to identify which are expressible as external calls and which depend on internals that won't port. Second, rewrite the external-facing tests as assertions that run against both the original and the port, with adversarial agents verifying that the rewrites don't weaken the assertions. Third, validate the judge: confirm it passes on the original code, then confirm it fails on deliberately broken code. In the guide's words, "a judge that doesn't catch breakage isn't a judge."